Counting entities across joined tables with `COUNT(*)` counts result rows, and a many-to-many join can multiply those rows. Counting distinct identifiers avoids the inflated figure:

```sql
COUNT(DISTINCT a.id)
```

In this expression `a` is the alias of the table that holds the entities. Using it in place of `COUNT(*)`, and always checking row counts after a join, are safeguards against join explosion recommended by `/validate-data`, a skill in the data plugin of Anthropic's knowledge-work-plugins GitHub repository.